**The connected login sets the boundary**

When an admin connects a CRM to a channel, they do so with a particular login, and that login has its own visibility into CRM data. Records outside that visibility are out of reach through the connection. This is the boundary for Claude Tag, the @Claude in the channel: it sees only the CRM data that the admin-connected login is able to see.